**Q: Why three tiers for MCP SDKs?**

Each tier had its own job in SEP-1730, the Model Context Protocol (MCP) SDK tiering proposal created on 2025-10-29. Tier 1, labeled fully supported, ensures that users have a well supported, fully featured SDK to pick. Tier 2, for SDKs committed to becoming fully supported, provides a clear pathway for SDKs that are improving. Tier 3, the experimental tier, allows experimentation without creating barriers to entry.

Put together, the three levels serve people who need a dependable SDK, maintainers who are working toward full protocol support, and early-stage or specialized projects. SEP-1730 has reached Final status and stands as a historical record of the design as accepted.